A department chair hears students joke that the longest answer is always right, and she wants questions where each wrong choice tells a teacher something.

For multiple-choice items, Anthropic's `k12-check-for-understanding` skill gives Claude four rules. Each distractor (wrong choice) corresponds to one specific error, preferably a documented one. At least one distractor reflects a prerequisite gap, meaning prior-grade content not yet secure, and at least one reflects an on-grade confusion, so responses route to different next steps. The key (correct choice) must not be distinguishable by format, length or specificity. Finally, a distractor is "a place a real student's reasoning lands": when the error is worked on that stem's numbers, it arrives at that choice. This last rule is checked at `references/verification.md`, on the written files.